All 400 responses land in one "bad request" bucket in a semiconductor firm's transcript collector. One very long desktop session keeps landing there although its parameters are valid, and the developer considers searching the error text for "too large".

In the Compliance API, local sessions run on users' machines, and `GET /v1/compliance/apps/sessions/local/{session_id}/messages` can refuse a page of a very large one. No other endpoint returns this error. It shares the `invalid_request_error` type with the other 400s, and its message might be reworded, so the reliable signal is the code in `error.details.error_code`. In Python, with `body` as the parsed JSON response:

```python
details = body["error"].get("details") or {}
too_large = details.get("error_code") == "transcript_page_read_limit_exceeded"
```

When `too_large` is true, the collector must not resend the same request. If the request used `order=desc`, the session should be read oldest first instead.